Listing retired Claude models by cloud platform shows where each may still be reached. Claude Models on Google Cloud (Google managed) is the exception for three of them: Claude Opus 4.1, Claude Opus 4 and Claude Sonnet 4. Bedrock is a second exception for Claude Opus 4.1, and Amazon Bedrock (bedrock-runtime) is the sole one for Claude Sonnet 4.5. Outside those pairings, all four models are retired.